**What's the fix, in order, for restricted calls from a limited sandbox?**

*New to Claude Managed Agents and I've inherited sandbox code that calls the Claude API, partly with a key from a different organization. Where do I start?*

Managed Agents (beta, header `managed-agents-2026-04-01`) rejects some Claude API calls from cloud sandboxes with `limited` networking. Work through it this way:

1. Find the calls in your sandbox code that the restrictions affect.
2. Move those calls out of the sandbox.
3. For a call that can't move, check whether you can trust the organization that owns its credential instead.

One shortcut is off limits: do not replace the other organization's key with an API key or access token from the session's organization, which is the organization that runs the session.